**We always scramble the week before someone joins and forget something. What does the `/onboarding` template in Anthropic's HR plugin say should be done ahead of the first day?**

The "Pre-Start (Before Day 1)" checklist has six items. Send a welcome email with the start date, time and logistics. Set up accounts: email, Slack and the tools for the role. Order equipment, meaning a laptop, monitor and peripherals. Add the new hire to the team calendar and recurring meetings. Assign an onboarding buddy, for which the template leaves a `[Suggested person]` slot. Finally, prepare a desk or remote setup instructions. The checklist is part of the output template of the `/onboarding` skill in the `human-resources` plugin, published in Anthropic's anthropics/knowledge-work-plugins repository.